**Where the Amazon Bedrock retention mode lives: region, endpoint and project**

When a company offers zero data retention (ZDR) for Claude to its end customers on Amazon Bedrock, ZDR applies to a whole AWS account. The retention mode that the company sets during setup is not one switch, however. The value `none` makes Amazon Bedrock block any model that would store requests or responses, and it has to be set at several scopes.

*Region.* The work is repeated in every AWS region that the company uses, and only in accounts that have ZDR.

*Endpoint.* `bedrock-runtime` and `bedrock-mantle` keep separate settings, so each is changed on its own. For `bedrock-runtime`, an AWS CLI command does it:

```bash
aws bedrock put-account-data-retention --mode none --region us-east-1
```

For `bedrock-mantle`, the company sends the request that AWS's data retention guide lists under "Set account-wide data retention in a specific Region", with the mode `none`.

*Project.* In the `bedrock-mantle` setup, a mode set on a project takes precedence over the account's mode. The account-wide request therefore leaves such a project on its own mode, and each one must be changed too.

Some cases call for the Anthropic account team instead of a change. If the account or project serves Claude Fable, the mode stays as it is, because `none` can block Claude Fable. The mode also stays unchanged if the `bedrock-mantle` model check returns `allowed_modes` without `none`. If the account or a project was set up for Enterprise Frontier Safeguards, the company asks the account team before changing its mode.